The Binder Gauntlet guide (anthropics/life-sciences) lists three likely reasons why its jobs stay Pending on a cluster: no GPU node is free, the GPU pool needs a node selector or toleration, or the cluster names the GPU resource differently. Users should read the pending pod's Events lines, or ask Claude to describe the pod and read them out, and then fix the Kubernetes block of `TOOLS.md`. The platform team can say what a GPU job in the namespace must carry. Further cases, including image pull errors, volume access modes and OOMKilled, are covered in `cluster/README.md`.